"READ FOR TRIAGE, NOT OPINION" is the banner placed under the title of the triage memo that the cease-desist skill in Anthropic's claude-for-legal ip-legal plugin writes about an incoming cease-and-desist letter. The banner states that the memo is an intake scan and options analysis, not a legal merit opinion. It also says that every cited statute, rule or case is flagged for SME verification, and that "every merit call is the counsel's, not this skill's."